Work orders at a window-cleaning company are PDFs that Claude fills in. Before the values are applied, a checking script looks them over, but on failure it reports nothing more than "check failed." Claude learns that something is wrong and has no hint about which field to correct.

When a validation script ships inside an Agent Skill (a directory of `SKILL.md` instructions and scripts that Claude runs), its errors should be verbose and specific. A useful message names the faulty item and lists the valid choices:

```text
Field 'signature_date' not found. Available fields: customer_name, order_total, signature_date_signed
```

That line shows both the mistake and the likely repair: the plan said `signature_date`, and the form has `signature_date_signed`. Detailed output of this kind helps Claude fix the plan and validate again before the PDF is changed.